An operations lead named Tomás keeps an inventory of every integration his team uses. Before a colleague connects Claude to the company's SaaS analytics, he wants to write down exactly which actions the connection makes available.

The integration is the Baremetrics plugin in the Claude marketplace, described there as read-only access to Baremetrics SaaS analytics. A tool is a named action that the plugin offers to Claude, and the Baremetrics plugin provides 17 of them:

```
get_account
list_sources
get_metrics_summary
get_metric
get_metric_customers
get_metric_plans
get_cohorts
list_customers
get_customer
list_customer_events
list_subscriptions
get_subscription
list_plans
get_plan
list_charges
get_charge
list_events
```

Tomás copies all 17 names into his inventory. He notes that every name begins with `get_` or `list_`, which is consistent with the plugin being read-only.